**Q: Is there a way to find out whether a laptop can handle Claude Desktop tasks before I install anything on it?**

Yes, run the Claude Desktop readiness check. It is a small standalone program that confirms whether a device can run Claude's virtual machine, which Claude Desktop runs locally for tasks, where Claude works with files and tools on the user's device. The check requires no installation and no sign-in, so you can use it before Claude Desktop is on the machine. That makes it a useful first step when preparing Claude Desktop on third-party (3P), the standard app plus a managed configuration that activates third-party inference mode. Among other things, it verifies working hardware virtualization and, on Windows, the Virtual Machine Platform optional feature.